**sandbox-runtime**

Anthropic's sandbox-runtime (github.com/anthropics/sandbox-runtime) gives Claude Code and Agent SDK agents lightweight isolation without containers. It enforces filesystem and network restrictions at the operating system level, and both the proxy and the filesystem restrictions are built in. Simplicity is its main advantage, since it needs no Docker configuration, container images, or networking setup. For many single-developer and CI/CD use cases it raises the bar significantly for little effort. Deployments that require stronger isolation are served by containers and VMs.